**Q: I assumed n8n's AI Workflow Builder was only useful for beginners. Does it do anything for people who already know n8n?**

It serves both groups, according to the Claude customer case study on n8n. Experienced users gain speed: the Claude-powered builder delivers roughly 80% of a target workflow without manual assembly, leaving engineers the final refinements. First-time users gain a starting point. n8n has thousands of templates, but many users choose the platform for unique use cases that templates don't cover. Ophir Prusak of n8n's Product Marketing team said, "It helps first-time users get over that initial mental hump of 'I don't know what I don't know.'"